What should the first lines of a scheduled labeling job do? A developer at a car wash chain is writing one that marks Claude projects by franchise, and intends to cache each category's settings on disk to save calls.

Code that uses project tags in the Admin API (beta, header `ce-project-tags-2026-10-09`) should begin every run by listing the tag keys, the organization's label categories:

```
GET https://api.anthropic.com/v1/organizations/apps/project_tag_keys
```

If that request returns a `404` error, the job stops the run and doesn't go on to the projects.

The disk cache should not hold `allow_any_value`. An organization owner can switch a key between **Predefined values only** and **Any value** at any time, so a setting saved yesterday may be wrong today. The job reads it fresh in each run and uses it only for that run.